**Error codes of the Claude API's Get Environment endpoint**

Get Environment (`GET /v1/environments/{environment_id}`, beta) has two error codes listed specifically for it:

- `claude_code_key_creator_not_member`, with HTTP status 400
- `organization_on_hold`, with HTTP status 400

Each code appears in the response body as the value of `error.details.error_code`. The list does not cover every possible failure, because Get Environment can also return the general HTTP errors, as any Claude API method can.